Status `429 Too Many Requests` tells an application that it has exceeded its rate limit on Claude in Microsoft Foundry. Two responses are recommended. In code, add retry logic with exponential backoff, meaning a wait that grows with each failed attempt. On the account side, consider asking for a higher rate limit, a request that goes through the Azure portal or Azure support.